Three hosts are exempt from the `https://` requirement when a developer logs in from a terminal to a self-hosted Claude Managed Agents server: `localhost`, `127.0.0.1`, and `::1`. A server reached at one of them can be addressed with `http://`. For any other host, such as `cma.example.com`, the address must begin with `https://`. The rule governs the server URL that the developer passes to `cma-server-admin login`, the command that starts sign-in through the identity provider.